Returning an image from a custom tool became possible in version 0.1.4 of the Claude Agent SDK for Python, when SDK MCP server tool calls gained support for image content blocks. Those servers trace back to version 0.0.22, released while the library was still the Claude Code SDK. That version introduced custom tools, built as in-process Model Context Protocol (MCP) servers, and also introduced hooks.